**Claude Tag deletion controls, largest to smallest**

Claude Tag, Claude working in a paired Slack workspace, offers five controls that delete its data, ordered here by reach:

1. Disconnect a workspace or Enterprise Grid, or uninstall the app from the workspace (on Enterprise Grid an uninstall doesn't always delete data).
2. Remove a channel's scope, the channel's entry holding its instructions and access.
3. Set a retention policy, where the organization has the setting, to delete inactive sessions.
4. Delete memory files.
5. Delete a routine.